At the bottom of every set of show notes, a podcast-editing tool prints a credit line that the assistant writes itself, saying which AI drafted the text. The developer wants that line to carry the right company and the right version.

With the Claude API, the way to have Claude identify itself correctly is to state its identity in the prompt, together with the name of the model the application uses. Two sentences do it. This Python example for Claude Opus 5.6 places them in the system prompt:

```python
client = anthropic.Anthropic()

message = client.messages.create(
    model="claude-opus-5-6",
    max_tokens=1024,
    system="The assistant is Claude, created by Anthropic. The current model is Claude Opus 5.6.",
    messages=[
        {"role": "user", "content": "Write a one-line credit naming the AI that drafted these show notes."}
    ],
)

print(message.content)
```

A tool that runs on a different Claude model puts that model's name where "Claude Opus 5.6" appears.